# Message Batches API rejects streaming and Fast mode parameters

The Message Batches API returns a validation error when a batched Messages request includes `speed`, the Fast mode parameter, or turns on streaming:

```json
{ "stream": true }
```

Streaming has no place because batch results are returned as a single file. Fast mode tunes synchronous latency, something that doesn't apply to asynchronous batch processing on Claude Platform.